MCP connectors give Claude access to a data source over the Model Context Protocol, and Anthropic lists those it considers relevant to financial services firms by category. Under credit and risk data, the list has Dun & Bradstreet, Moody's and Verisk. Under market and company data, it has Daloopa, FactSet, Fiscal.ai, LSEG, MSCI, Morningstar, PitchBook, S&P Capital IQ and FMP.